A substitute covering a history class wants to know in advance how the handout is organized. Anthropic's `k12-lesson-plan-creation` skill fixes the social studies worksheet, the `student_materials` document, at four sections:

```
sections:
  "Supporting question"    callout(student-task) from_shared:supporting_question
  "Sources"                from_shared:source_a ; from_shared:source_b
  "Analyze the sources"    for each question k:
                             group[ {type: from_shared, key: qk, label: "k"},
                                    answer_box ]
                           page_break
  "Make your claim"        group[ from_shared:exit_ticket, answer_box ~180pt ]
```

Here `from_shared` pulls content registered in the `shared` object of `lesson.json`. Students first see the lesson's supporting question in a student-task callout, then Source A and Source B. Each numbered analysis question is grouped with its own answer box, and a page break follows the questions. The final section, "Make your claim," holds the exit ticket, the lesson's closing evidence-based response, with an answer box of about 180pt.